Researchers in a Slack channel want Claude to read figures from a public statistics site that needs no login, but each request is blocked. The site happens to serve its data on port 8443.

No key is involved, so the fit is a domain entry in a Claude Tag access bundle. Claude Tag is Claude working in Slack on Team and Enterprise plans, and a bundle packages the access it gets in a channel, a workspace, or the organization. A domain entry lets a host through with no credential attached.

An Owner, or on Enterprise a Claude Tag admin, opens a bundle that reaches the channel and uses `Add` to create the entry. It takes the host, plus a port when the service isn't on 443, so here 8443 is needed. The entry allows only read requests until you change its methods, which already suits reading figures.